Dwayne manages a bike repair shop and wants a tag in the shop's Zoom Mail inbox for each supplier, maintained by a script that adds, changes and removes them. Zoom Mail's Labels endpoints cover this.

The Zoom plugin for Claude, in Anthropic's knowledge-work-plugins repository, includes a granular scopes reference listing the OAuth scope, meaning the permission string, for each endpoint. It gives these for Labels, each also listed with an `:admin` variant:

| Action | Scope |
|---|---|
| Create a label | `email:write:label` |
| Get a label | `email:read:label` |
| List labels | `email:read:list_labels` |
| Update a label | `email:update:label` |
| Patch a label | `email:update:label` |
| Delete a label | `email:delete:label` |

Update and patch are separate endpoints that share `email:update:label`, so whichever one the script calls to change a label, the reference lists the same scope.